`Your checkout has no branches (detached HEAD only)` is fixed by giving the repository a branch. Claude Code shows this error when `/code-review ultra` or `claude ultrareview` can't package a checkout as a git bundle because it has no branches or other refs. Create a branch at your current commit, then rerun the ultrareview:

```bash
git checkout -b <name>
```